**True or false: five claims about environments and resources in Claude Managed Agents**

In Claude Managed Agents, an environment is a reusable container configuration, and resources are the files, GitHub repositories and memory stores attached to a session. Judge each claim before reading its answer.

**1. "A TypeScript call to `client.beta.environments.create` must pass `managed-agents-2026-04-01` by hand."**
False. For this call, the SDK adds that beta identifier automatically.

**2. "An archived environment can be restored if someone archived it by mistake."**
False. `POST /v1/environments/{id}/archive` is a one-way step with no unarchive. The environment turns read-only and new sessions are barred from referencing it, although sessions that already exist go on running.

**3. "A 204 response to `DELETE /v1/environments/{id}` is the normal outcome."**
True. The delete operation returns 204.

**4. "A wrong `file_id` is discovered only when the agent tries to open the file."**
False. Resolution of resources takes place during session creation, so the create call is where a bad `file_id` surfaces. An unreachable GitHub repository is caught at the same moment rather than in the middle of a run.

**5. "A session with 1,200 file resources and two GitHub repositories is over the limit because of the second repository."**
False. Several repositories in one session are supported. The files are the problem, since a session accepts a maximum of 999 file resources, and 1,200 exceeds that by 201.